Claude Sonnet 5.5 shows different results for two thinking capabilities in the Claude Models API:

| Capability | Value |
| :-- | :-- |
| `thinking.types.between_tools.supported` | `true` |
| `thinking.types.disabled.supported` | `false` |

In practice, Claude Sonnet 5.5 accepts `thinking: {type: "between_tools"}`, the setting that turns off up-front thinking. It rejects `thinking: {type: "disabled"}`, the setting that turns thinking off, with a 400 error. An accepted `"between_tools"` setting can still be refused for a separate reason, such as an effort level the model doesn't allow with it.